**Q: Hi! Just learning my way around Claude. If I access it through a cloud provider rather than Anthropic's own API, can I still use the advisor?**

Yes, on two cloud offerings. The advisor tool pairs a faster executor model with a higher-intelligence advisor model that it consults mid-generation. It is available in beta in three places: the Claude API, Claude Platform on AWS, and Claude Models on Google Cloud (Anthropic managed).

On the Claude API and on Claude Platform on AWS, you can use it through either the Messages API or Claude Managed Agents, both in beta. On Claude Models on Google Cloud (Anthropic managed), support is listed for the Messages API, also in beta. Supported models vary by platform; Claude Platform on AWS, for instance, lists no Claude Mythos model for the advisor.